An aquarium keeper asks the maintenance bot for the salinity of the reef tank and the jellyfish tank. The model requests both readings in one reply, and the developer's draft adds a separate chat message to the history for each reading.

With tool use on the Claude API, each request is a `tool_use` block and each answer is a `tool_result` block. When a response from `claude-opus-5-6` holds several requests, all the answers share one user message whose content is a list, with one entry per request. The `tool_use_id` of each entry repeats the `id` of the block that asked for it. In the Python SDK:

```python
tool_results = [
    {
        "type": "tool_result",
        "tool_use_id": block.id,
        "content": json.dumps(run_tool(block.name, block.input)),
    }
    for block in response.content
    if block.type == "tool_use"
]
messages.append({"role": "assistant", "content": response.content})
messages.append({"role": "user", "content": tool_results})
```

`run_tool` stands for the app's own function that reads the tank sensor.